**Questions and Answers on GLG's Expert, Event and Account Tools**

*What is GLG, and where is it listed?*
GLG is a plugin that appears in the Claude marketplace at claude.com/marketplace/plugins/glg, under the tagline "Expert intelligence, instantly in your workflow". By the listing's account, it brings instant access to the world's largest expert network directly into Claude.

*How many tools does the plugin list?*
There are 13. In the listing's order, they are Download Call Transcript, Download Library Transcript, RSVP to Event, Expert Profile, Search Experts, Get Call Transcript, Library Event Details, Library Transcript, My Calls, Search Library, My Projects, Search My Calls and My Account.

*Which tools concern the experts themselves?*
Two tools are named for experts. One is Search Experts and the other is Expert Profile.

*Does the plugin have anything for events?*
It includes a tool called RSVP to Event. A second tool, Library Event Details, also mentions events in its name.

*Which tools are named for the user's projects and account?*
My Projects and My Account are both on the list. They share the "My" prefix with My Calls.

*What remains once those are set aside?*
Removing Search Experts, Expert Profile, RSVP to Event, My Projects and My Account from the 13 leaves eight tools, whose names refer either to calls or to the library.